**Q: What should a "parallelize your tool calls" prompt actually say? I'm worried Claude will batch calls that depend on each other and invent arguments.**

Cover both sides. Claude's latest models already succeed at parallel tool calling at a high rate unprompted, and a prompt can lift that to about 100 percent. State when to batch, when to go in order, and that guessing is forbidden. A shortened version:

```text
<use_parallel_tool_calls>
If you intend to call multiple tools and there are no dependencies between the tool
calls, make all of the independent tool calls in parallel. For example, when reading
3 files, run 3 tool calls in parallel. However, if some tool calls depend on previous
calls to inform dependent values like the parameters, do NOT call these tools in
parallel and instead call them sequentially. Never use placeholders or guess missing
parameters in tool calls.
</use_parallel_tool_calls>
```

The last two sentences address your worry directly.